**`currency`, `amount`, and `list_amount`: types and units**

`currency` in a row's `cost` object is always `"USD"`, but the two figures beside it aren't expressed in dollars. On `GET /v1/organizations/analytics/cost`, part of Claude Platform's beta Usage and Cost Analytics API, `amount` and `list_amount` are decimal strings that count cents with six decimal places. In this example the discounted cost is $412.80 and the list-price cost is $516.00:

```json
"cost": {
  "currency": "USD",
  "amount": "41280.000000",
  "list_amount": "51600.000000",
  "requests": null
}
```